**Decision guide: narrow or account-wide AWS policy exception for EFS storage**

When you set up customer-owned storage on Amazon S3 for Enterprise Frontier Safeguards (EFS, beta), your AWS organization policies need to allow access from Anthropic. You can make an account-wide exception or write a narrower one. **Test setup**, the check in the Claude Console's **Connect storage** dialog, tests the resulting setup.

**The account-wide exception** is the only kind with which Anthropic has seen **Test setup** pass. Pick it if you want the path with observed success.

**A narrower exception** should be enough, though Anthropic hasn't seen the test pass that way. If you write one, it must allow:

- both `sts:AssumeRole` and `sts:SetSourceIdentity`;
- callers that are IAM roles in Anthropic's AWS account with names beginning `anthropic-storage-broker-`;
- callers in that same account with names beginning `anthropic-review-broker-`.

The list is short because of how access works. Those two calls are aimed only at the setup's roles in the account holding your bucket, and the setup files allow Anthropic's callers nothing beyond them. What follows in Amazon S3 and AWS KMS runs under the setup's roles, which belong to your own AWS account.

One gap matters when you judge the result. **Test setup** never exercises the `review` role. An exception that names only `anthropic-storage-broker-` isn't shown to be complete by a passing test, so read the exception yourself and confirm that `anthropic-review-broker-` is covered too.